**Design note: what a provisioning form for Claude Tag credentials should offer**

This note covers an internal form that creates credentials in a Claude Tag Bundle through the Claude Tag API, a beta limited to Claude Enterprise organizations.

**Bearer panel.** A `bearer` credential consists of request headers. The panel starts with one row and stops offering new rows at 16, matching the 1–16 range for `headers`. Name inputs are capped at 128 bytes. Value inputs are capped at 8,192 bytes.

**JWT panel.** An `oauth2_jwt_bearer` credential has Claude Tag sign a JSON Web Token (JWT) and trade it for an access token. The lifetime input, which maps to `jwt_lifetime_seconds`, accepts integers from 1 through 3,600. The five text inputs for `token_endpoint`, `issuer`, `audience`, `subject` and `scope` each get a 4,096-byte cap.

**Options the form leaves out.** Requests came in for an HTTP method filter, a port selector and a field for extra JWT claims. The API has none of these settings, so the form can't send them. An existing credential that has such a setting shows up through the API with `read_only` equal to `true`.

**Labeling read-only rows.** In the list of existing credentials, a read-only row should say "Manage in claude.ai". We rejected "Read access only" because the flag concerns the changes that this API can make to the credential, and the label would suggest a limit on Claude that the flag doesn't express. We also rejected "Active" as a default status for these rows. Some credentials are read-only precisely because Claude can't use them: they await approval, or they aren't enabled in claude.ai.